**Keeping an agent going past 200k tokens**

A Claude agent that works through a long task may need more room than the typical 200k token context limit allows. One way past the limit is to have the conversation history compressed automatically whenever token usage exceeds a configurable threshold. In the Anthropic Python SDK (version 0.74.1 or later), this behavior is called automatic context compaction, and the Claude Cookbook covers it in a recipe of the same name dated November 24, 2025. Developers on Opus 4.6 are pointed to server-side compaction, which needs no SDK-level configuration.